A company selling invoice-parsing software deploys it for customers on different clouds: some use AWS, some Google Cloud, some Microsoft. The team needs Claude's reply in a fixed JSON shape everywhere, and is considering a regex fallback for any cloud that lacks support.

Structured outputs, the Claude Platform feature that returns JSON following a schema, has stable status on all of these platforms:

- Claude API
- Amazon Bedrock
- Amazon Bedrock (bedrock-runtime)
- Claude Platform on AWS
- Claude Models on Google Cloud (Anthropic managed)
- Claude Models on Google Cloud (Google managed)
- Microsoft Foundry

AWS customers are covered by three of the entries, Google Cloud customers by both the Anthropic managed and Google managed options, and Microsoft customers by Foundry. The team can build its extraction on structured outputs for each of those deployments, choosing a model that supports the feature, such as `claude-opus-5-6`.